A landscaping firm's quoting agent has a file explaining how to price turf, gravel and labour. In tests, where that file is pasted into the system prompt, quotes score well. In the live app, where the agent must locate the file itself, some quotes ignore the pricing rules.

The two setups answer different questions, and the `/claude-api hillclimb` workflow for tuning a Claude app against an eval treats both as valid. Appending a skill or instruction file to the system prompt isolates "is the content good?". Loading it through the app's real skill-discovery path also tests "does the model find and use it?".

The firm's tests have only ever asked the first question, while its symptom concerns the second. Before tuning begins, the developer chooses the discovery path and rewires the eval runner to load the pricing file the way the live app does.